When a small publisher bought a book-blurb writer built on Claude, a test suite came along with it: some sample manuscripts, a runner script and a grader that nobody on the new team wrote. It executes without errors, and the team wants to start tuning prompts against it.

The `/claude-api hillclimb` flow, which improves an app in rounds against a fixed eval, calls for an audit first. All three parts get examined: the cases, the runner and the grader. The reason is that an eval not built with the `/claude-api build-eval` flow has not had those checks. The flow also has a shorter list of checks that must pass before round 1, such as recomputing the headline number from raw per-case results. That list is only the must-pass subset, so clearing it does not replace the full audit of the inherited suite.